The owner of a print shop's order estimator wants Claude Haiku 4.5 to think over each calculation before running the next, and can't find where the opt-in belongs in either the Python code or the terminal test.

Claude Haiku 4.5 offers only manual extended thinking (`type: enabled` with a token budget). For interleaved thinking, which is thinking between tool calls, that mode needs the beta header `interleaved-thinking-2025-05-14`, sent through the beta Messages interface of the Claude API. In Python, the call becomes `client.beta.messages.create(..., betas=["interleaved-thinking-2025-05-14"])`. The `ant` CLI takes a `--beta` flag and reads the body as YAML from a heredoc:

```bash
ant beta:messages create --beta interleaved-thinking-2025-05-14 <<'YAML'
model: claude-haiku-4-5-20251001
max_tokens: 16000
thinking:
  type: enabled
  budget_tokens: 10000
tools:
  - name: calculator
    description: Perform arithmetic calculations.
    input_schema:
      type: object
      properties:
        expression:
          type: string
          description: The math expression to evaluate.
      required:
        - expression
messages:
  - role: user
    content: "What do 400 posters at $3 each cost?"
YAML
```

On Claude Sonnet 4.6 the header still works, but it is deprecated.